Product captions for a secondhand vinyl shop are one sentence long. The developer who generates them with Claude sees no need for deliberation and wants to switch the reasoning step off entirely to save time and money.

That step is thinking, the work Claude does before it answers. In the Claude Messages API, the off switch looks like this in Python:

```python
thinking={"type": "disabled"}
```

Only a few Claude models let a developer turn thinking off, so the shop cannot count on this value for every model. In Managed Agents, thinking is always on.

Lowering effort is the better first step. Effort changes how readily and how deeply Claude thinks, and reducing it is the remedy when routine requests cost too much or take too long. The developer lowers effort for captions and checks speed and cost before considering `"disabled"`.